**Q: Java SDK, Claude Managed Agents. Which builder defines the agent, and where do the model and prompt go?**

Use `AgentCreateParams.builder()` from `com.anthropic.models.beta.agents`. Give it a name, a model, a system prompt and tools, call `.build()`, and pass the result to the beta agents API:

```java
import com.anthropic.models.beta.agents.AgentCreateParams;
import com.anthropic.models.beta.agents.BetaManagedAgentsAgentToolset20260401Params;
import com.anthropic.models.beta.agents.BetaManagedAgentsModel;
import com.anthropic.models.beta.agents.BetaManagedAgentsWebFetchToolConfigParams;
import com.anthropic.models.beta.agents.BetaManagedAgentsWebSearchToolConfigParams;

var agent = client.beta().agents().create(AgentCreateParams.builder()
    .name("Coding Assistant")
    .model(BetaManagedAgentsModel.of("claude-opus-5-6"))
    .system("You are a helpful coding assistant.")
    .addTool(BetaManagedAgentsAgentToolset20260401Params.builder()
        .addConfig(BetaManagedAgentsWebFetchToolConfigParams.builder().enabled(false).build())
        .addConfig(BetaManagedAgentsWebSearchToolConfigParams.builder().enabled(false).build())
        .build())
    .build());
```

The model ID, `claude-opus-5-6` in this case, is wrapped with `BetaManagedAgentsModel.of(...)`. The prompt goes in `.system(...)`, and `.addTool(...)` attaches tools, here the agent toolset with both web tools disabled. The returned agent exposes `id()` and `version()`, which you can hand to a session.